Omar's math tutoring bot, written in Python without tools, keeps only the last ten messages to control size. Students complain that it forgets the problem they started with.

Manual context compaction is a better fit than truncation, because it condenses the earlier conversation into a summary. The Anthropic Python SDK's `compaction_control` parameter works with `tool_runner` for tool-using agents, so a plain chat loop needs its own version. The Claude Cookbook of November 24, 2025 lays out four steps:

1. Track token usage after each turn.
2. When the threshold is exceeded, request a summary.
3. Replace the conversation history with that summary.
4. Continue the conversation with the compressed context.

Its example begins with a threshold constant:

```python
COMPACTION_THRESHOLD = 3000  # Compact when tokens exceed this (low for demo purposes)
```

Omar should treat 3,000 as a demo value. With Opus 4.6, server-side compaction is recommended.